The inventory-planner skill in Anthropic's Small Business plugin runs five data quality checks before any math and reports what they find. It flags negative stock, which means the count is wrong. It looks for items with sales and no stock record, or stock and no sales record, and for duplicate SKUs with different names. It says so when history covers fewer than 28 days, since the 28-day velocity (selling rate) will not be reliable. Last, it finds zero-sales stretches that coincide with zero stock.